`block.id` determines how a Python manual streaming loop treats a Claude API tool call whose parsed input fails validation. The ID is usable, so the call receives an answer and the request is not retried:

```python
tool_results.append({
    "type": "tool_result",
    "tool_use_id": block.id,
    "is_error": True,
    "content": json.dumps({"INVALID_JSON": json.dumps(args)}),
})
```

Here `args` is the rejected `block.input`, and the tool itself is never run. The case differs from a `ValueError` raised during streaming for unparseable JSON, where no ID exists to answer.